# Contact Center Integration in the Zoom Plugin: An Overview

The Zoom plugin is a partner-built Claude plugin for planning, building and debugging Zoom integrations. It lives in the GitHub repository anthropics/knowledge-work-plugins. One of its use-case guides, Contact Center Integration, deals with building support and engagement workflows on Zoom Contact Center, and its scope spans app, web and mobile surfaces.

## Skills involved

Four of the plugin's skills are listed as needed for this work. The `contact-center` skill is the primary one. The other three each cover a narrower concern: `zoom-apps-sdk` is for Contact Center apps that run in the Zoom client, `zoom-rest-api` is for Contact Center API automation, and `zoom-oauth` is for authorization patterns.

## Where the integration runs

A surface is the place where the integration runs, and the guide asks the developer to choose one from three options. The integration can be a Contact Center app inside the Zoom client, an embed on a website, or a native mobile app.

## What the guide considers worth building

Four use cases are singled out as high-value:

- An agent notes app keyed by engagement.
- CRM integration with Smart Embed events.
- Campaign-driven routing to chat/video channels.
- A native app rejoin flow for dropped video sessions.

For further detail, the Contact Center Integration guide points readers to the `SKILL.md` and `RUNBOOK.md` files in the plugin's `contact-center` skill folder.